Streaming logs from a real-estate listing checker puzzled its author. He had turned on streaming for Messages API requests that declared the browser use tool, `browser_toolset_20260801`, and he had written a small parser to stitch half-finished JSON fragments back together. The parser never had anything to stitch: when Claude called `navigate` or `left_click`, the arguments showed up all at once.

Nothing was broken. The browser use tool lets Claude act on webpages in a browser that the application runs, through member tools such as `navigate`, and it supports whole-input streaming only. In a streamed response, each member's `input` is delivered as a single, complete `input_json_delta`. He can delete the fragment buffer and parse that one delta directly. Adding the `fine-grained-tool-streaming-2025-05-14` beta header is no way around this, because a request that combines it with the browser toolset is rejected with an `invalid_request_error`.